How can a music school's Rust program tell that Claude has finished all the practice plans it submitted together? The developer wants an actual check before moving on to print them.

With the Message Batches API, the batch object has a `processing_status` field. In the Anthropic Rust SDK, code compares it with `MessageBatchProcessingStatus::Ended` and keeps waiting while the two differ:

```rust
let mut batch = batches.create(requests).await?;
while batch.processing_status != MessageBatchProcessingStatus::Ended {
    tokio::time::sleep(std::time::Duration::from_secs(60)).await;
    batch = batches.retrieve(&batch.id).await?;
}
```

Each pass sleeps, here for 60 seconds, then overwrites `batch` with a fresh copy from `retrieve`. That reassignment is why `batch` is declared `mut`, and it is what lets the condition see a new status. The sleep needs `cargo add tokio --features time`. The wait can be long, because a batch can take up to 24 hours.